Two papers reaching opposite conclusions leave a reviewer needing both an explanation and further evidence. The researcher can describe the two claims, stating what the first paper found and that the second reports the reverse, and put the conflict to Claude as a follow-up in the literature review conversation. The reasons for the disagreement are then analyzed by Claude, which also looks for other sources that could help the researcher understand the discrepancy and resolve it.